Word time offsets and channel separation are both switched on, and the language is given as en-US, in the sample Zoom Scribe batch job from the partner-built Zoom plugin for Claude. The request body writes these three choices as `"word_time_offsets": true`, `"channel_separation": true` and `"language": "en-US"`. All of them sit together in the object named `config`, which is posted to `https://api.zoom.us/v2/aiservices/scribe/jobs` with the rest of the job.